A setup script at an online grocery retailer asks Anthropic to check a new Amazon S3 bucket and gets a 400 error. The developer's handler branches on an error code, finds none, and logs only "unknown failure."

The missing code is expected in one case. The script is activating External Storage, Anthropic's record of a bucket used for customer-owned storage in Enterprise Frontier Safeguards (EFS, in beta), through the Admin API's Python SDK call:

```python
storage = client.beta.organization.external_storage.activate(
    "estrg_01SDCCSbTxrXDpWc1phhtcfK"
)
```

If Anthropic refuses the bucket's AWS account ID, its name, or its region, this request returns a 400 error without `error.details.error_code`. The instructions are in the error's `message`, which says what to do. The developer should have the handler log `message` as well, then follow it to fix the refused value.